**Q: Can one Claude Tag Bundle rule match every host? I'd like an allow-everything rule for one Bundle and a deny-everything rule for another.**

Only the first of those is possible with the `*` entry. To allow every host, send `["*"]` as `match.hosts` to the Claude API's beta Create Bundle Domain endpoint, `POST /v1/organizations/claude_tag/bundles/{bundle_id}/domains`, which adds a network rule (a Bundle Domain) for the sessions that can use the Bundle.

```json
{
  "action": {"type": "allow"},
  "match": {"hosts": ["*"]}
}
```

Two restrictions apply. You cannot use `*` in a block rule, so a block names its hosts as hostnames or as `*.` followed by a domain. You also cannot combine `*` with other hosts, which rules out a list such as `["*", "example.com"]`.